Coding scores near those that Claude Fable 5.1 earned at higher effort were within reach of Claude Fable 5.2 at its lowest effort level, according to Anthropic's testing. Claude Fable 5.2 also beats past models on coding evaluations when they are compared at that bottom level. The level is `low`, and it fits high-volume work such as subagents that need to be both fast and intelligent, along with rapid exchanges and tasks whose requirements are already clear.